Lab results at a veterinary clinic live in a folder on the practice's computer, and none of them has a web address. The developer of the clinic's software was about to build a temporary link service just so Claude could read them.

No link is needed. The Messages API of the Claude API accepts a PDF as base64, an encoding that turns the file's bytes into text, and that text rides inside the request. It goes in a `document` content block:

```python
{
    "type": "document",
    "source": {
        "type": "base64",
        "media_type": "application/pdf",
        "data": pdf_data,
    },
}
```

In this Python example, `pdf_data` holds the encoded string. The data counts toward the request payload, which is limited to 128 MB on the first-party Claude API, with limits that vary by platform. The file must be a standard PDF without a password or encryption.